`temperature`, `top_p` and `top_k` cannot be sent on Claude API version `2026-10-21`. A request that includes any one of them receives a 400 `invalid_request_error`, whatever the value and whichever model it names. The rule differs from version `2023-06-01`, where the version-level check on `temperature` is that it falls within 0.0 to 1.0. Delete all three parameters from requests that use `2026-10-21`.